Once a product photo has been uploaded to the Files API, a C# request to the Claude API can point at it by id instead of carrying base64 data or a URL. The id goes into a `FileImageSource`, and that object becomes the `Source` of an `ImageBlockParam` in the user message's content list. For images with no Files API id, the C# SDK offers `Base64ImageSource` and `UrlImageSource` as the other choices for the same property.